**Five settings at the top of a SKILL.md file**

Identifying a skill, describing it in /help, hinting at its arguments, pre-approving its tools and overriding its model are five things an author can do in the YAML frontmatter of a Claude Code skill stored as `skills/<name>/SKILL.md`. The corresponding fields, in that order, are `name`, `description`, `argument-hint`, `allowed-tools` and `model`. This list of five supported fields appears in the example-command skill of Anthropic's example-plugin, in the GitHub repository `anthropics/claude-plugins-official`.